A platform engineer at a logistics company has inherited a Claude Managed Agents agent from another team. She wants to see, from Terraform, which custom tools it carries and how each one is described.

The `anthropic_beta_agent` data source in Anthropic's Terraform provider (`anthropics/anthropic`, in public beta) reads an existing agent by its identifier:

```hcl
data "anthropic_beta_agent" "dispatch" {
  agent_id = var.agent_id
}
```

The agent's tools come back in the read-only `tools` list. A custom tool entry, documented as `tools.custom`, exposes four attributes:

- `name` (String)
- `description` (String)
- `input_schema` (String)
- `permission_policy` (nested attributes)

All four are read-only, so she can inspect them through the data source but cannot set them there. The first three are plain strings. Only `permission_policy` has a nested schema beneath it.